# Questions new Claude Code users ask when something goes wrong

**I can't tell what the problem is. Where do I begin?**
Type `/doctor` inside a Claude Code session. It automatically examines your installation, your settings, your extensions, and your context usage, then suggests fixes. Those fixes are applied only after you confirm them.

**What if `claude` doesn't launch, so I have nowhere to type `/doctor`?**
Use the shell version, which has no slash:

```bash
claude doctor
```

**How do I check on my MCP servers?**
Run `/mcp` in a session. It checks MCP (Model Context Protocol) server status.

**Claude Code is using a lot of CPU and memory on our big repository. Is that expected?**
Large codebases can make Claude Code consume significant resources. Three habits help. Use `/compact` regularly so that the context stays smaller. Quit and relaunch Claude Code when you finish one major task and before you start the next. Consider adding large build directories to `.gitignore`. For a project whose build output lives in a folder named `build`, the entry would be:

```text
build/
```

**My context is full, yet `/compact` says `Not enough messages to compact.` Why?**
Compaction summarizes conversation turns, and this conversation has too few of them. How full the context is and how many turns the conversation has are separate things. If you pasted one very large block of text early on, that paste can fill the context while leaving too few turns to summarize.